Autodesk Fusion, Infor, Microsoft 365, and Oracle NetSuite are the four products that have a connector in Anthropic's Claude plugin for manufacturing work. When a company runs a system outside this list, it saves regular exports to Microsoft 365, and Claude uses those files. The plugin that includes these four connectors is Claude for Manufacturing.